`scripts/check_fillable_fields` is the first script that Claude runs in Anthropic's example Agent Skill for filling out PDF forms on Claude Platform. The instruction file `pdf/forms.md` tells Claude to check whether the PDF has fillable form fields by running this command from that file's directory:

```bash
python scripts/check_fillable_fields <file.pdf>
```

Depending on the result, Claude goes to either the "Fillable fields" or the "Non-fillable fields" instructions and follows them. The script's result therefore selects the next step of the workflow.